A tool defined as a Java class can carry explanatory text at two levels in the JSON schema that the Anthropic Java SDK generates for it. Guidance on when and how the whole tool should be used belongs at class level, where the annotation is `@JsonClassDescription`. An explanation of a single parameter, such as a unit of temperature, belongs on that parameter, where the annotation is `@JsonPropertyDescription`.

```java
import com.fasterxml.jackson.annotation.JsonClassDescription;
import com.fasterxml.jackson.annotation.JsonPropertyDescription;

@JsonClassDescription("Get the weather in a given location")
static class GetWeather {

    @JsonPropertyDescription("The unit of temperature")
    public Unit unit;
}
```

Here `Unit` is an enum that the application defines.